**Q: Before I ship a Claude Code plugin whose commands and agents use MCP tools, what practices should I have covered?**

The plugin-dev toolkit's guide to using MCP (Model Context Protocol) tools in commands and agents concludes that effective usage requires six practices:

1. Understand the tool schemas, which the `/mcp` command shows.
2. Pre-allow tools in commands appropriately, by listing them under `allowed-tools` in the command's frontmatter.
3. Handle errors gracefully.
4. Optimize performance with batching and caching.
5. Provide good UX (user experience) with feedback and clear errors.
6. Test thoroughly before deployment.

Pre-allowing a single tool, as in the second practice, looks like this:

```markdown
---
description: Create a new Asana task
allowed-tools: [
  "mcp__plugin_asana_asana__asana_create_task"
]
---
```